A report in Claude Science is a write-up of your analysis that Claude produces when you ask for one in the chat. Its numbers are footnoted to their sources, so a reader can see where each value came from. Word is an available format: you can ask Claude to deliver the report as a Word file.